Claude Code has just finished a task for a freelance web developer, and her cursor is back at the prompt. Out of habit she always types the next message, but she suspects there are other moves available.

Anthropic's April 15, 2026 session management guide treats every turn in Claude Code as a branching point with five options:

- Continue by sending another message in the same session.
- Use `/rewind` (Esc Esc) to jump back to a previous message and try again from there.
- Use `/clear` to start a new session, usually with a brief distilled from what was just learned.
- Compact, which summarizes the session so far and keeps going on top of the summary.
- Delegate the next chunk of work to a subagent, an agent with its own clean context, and pull only its result back in.

Continuing is the most natural course. The other four exist to help manage context.